`{"type": "restrict"}`, labeled **Restrict** in claude.ai, is the Claude Tag `guest_policy` value under which Claude doesn't answer while a Slack guest is in the channel. The policy covers everyone in the channel, not just the guest. Its counterpart `{"type": "allow"}`, labeled **Full access**, has Claude answer. The presence of a guest isn't always required: in channels shared through Slack Connect or across an Enterprise Grid, the guest restrictions can apply with no guest. The setting belongs to the Claude Tag API, a beta available only to Claude Enterprise organizations.